Want to know what a big multi-agent job will cost before launching it across everything? Try it on a limited portion first. With a Claude Code dynamic workflow, the script Claude writes to orchestrate subagents, one directory or one narrow question gives a sense of the token spend. Should the run prove more expensive than you want, you can halt it whenever you like from the `/workflows` view, and finished work is usually, though not always, retained.